A ski resort has an agent compile a snow-and-lift bulletin on a recurring timetable. The developer wants every run limited during the quiet weeks, unlimited over the holiday peak, and limited again in January.

In Claude Managed Agents, a scheduled deployment can carry a budget of its own, and that budget is copied onto each session the deployment fires. One setting therefore caps every bulletin run, with no need to handle each session separately.

The seasonal plan works because a deployment budget has different update rules from a session budget: it can be cleared and re-added. The developer clears it before the holidays and adds it back afterwards. An individual session is stricter. Its budget can be set only at creation, and once removed with `budget: null` it can never be re-added, so the on-and-off switching belongs on the deployment.